`billing_policy` is a request parameter for which the Anthropic CLI (`ant`) added beta support in version 2.11.0, released 2026-11-17. Webhook events for external key failure and recovery arrived in that release too. Earlier webhook work had shipped in version 1.44.0 (2026-10-20), which added org webhook endpoints and user profile enforcement events.